`claudeCode.newLook` is the setting that controls the new look of the Claude Code panel in VS Code. From version 2.1.339, new installs start in that look, and turning the setting off goes back. The release gave the new look suggested tasks, where Claude proposes a follow-up and one click starts it in a new session. It also added Find in the chat with Ctrl+F (Cmd+F on macOS), a way for Claude to rename its session, and forms for answering MCP servers that ask for your input.